**Lab exercise: convert a plain Go tool to programmatic tool calling**

*Starting point.* You have this custom tool for the Claude API, written with the Anthropic Go SDK:

```go
lookup := &anthropic.ToolParam{
    Name:        "lookup_order",
    Description: anthropic.String("Look up an order by id. Returns it as JSON."),
    InputSchema: anthropic.ToolInputSchemaParam{
        Properties: map[string]any{"order_id": map[string]any{"type": "string"}},
        Required:   []string{"order_id"},
    },
}
```

*Tasks.*

1. Enable programmatic tool calling, so that the code execution tool is an allowed caller of `lookup_order`.
2. Give Claude one sample input for the tool.
3. Write the expression that passes a container id, held in the variable `id`, on the request that follows a pending call.

*Solution.*

```go
lookup.AllowedCallers = []string{"code_execution_20260120"}
lookup.InputExamples = []map[string]any{{"order_id": "A-1001"}}

tools := []anthropic.ToolUnionParam{
    {OfCodeExecutionTool20260120: &anthropic.CodeExecutionTool20260120Param{}},
    {OfTool: lookup},
}

container := anthropic.MessageCreateParamsContainerUnion{OfString: anthropic.String(id)}
```

*Discussion.* Task 1 takes two edits. Setting `AllowedCallers` is one, and declaring `CodeExecutionTool20260120Param` beside the custom tool is the other. The field is a `[]string`, so a single caller is still written as a slice.

In task 2, `InputExamples` is a slice of `map[string]any` values, and each map is one sample input. The sample uses the key `order_id` with a string value, which matches the schema. The finished tool sets both fields, and neither needs a beta header.

For task 3, `Container` on `anthropic.MessageNewParams` is a union type, and `OfString` is the variant that carries a bare id. The API rejects the follow-up to a pending call if the id is missing.